**Q: Am I right that the attacks in the Trajectory Labs prompt injection evaluation weren't tuned against any of the models that were scored?**

That's right. In the evaluation Anthropic commissioned from Trajectory Labs, which covered Claude Code and Codex as of July 17, 2026, the attacks were optimized against Claude Opus 4.7. That model is not in the reported set, so every model in the evaluation faced the attacks as unseen ones. Reasoning effort settings differed between vendors: GPT-5.6 Sol was run on "max" reasoning effort, to test performance at its highest level of reasoning, and all Claude models were run on high effort.